An online tutoring company is opening to teachers abroad, and its founder, Mateo, has two questions: will identity checks work with documents and languages from many places, and can he try them without paying at first? The Didit listing in the Claude marketplace gives figures for both. It claims coverage across 220+ countries, 14,000+ document types and 48+ languages. It also states that there are 500 free verifications every month. These numbers are Didit's own claims for the Didit MCP server, which gives Claude access to Didit's identity and fraud tools over natural language. If Mateo expects a few hundred new teachers a month, the figure to compare against is that monthly allowance of 500.